**Feeding per-customer usage into your own reports**

Copying numbers from the Claude Console by hand isn't necessary when a weekly report needs each linked customer's usage. A server can fetch usage broken out by user profile, where each Linked billing customer has one profile in your organization. The totals cover both payers, just as the Console's do: a request counts whether your organization or the customer paid for it. The interface for this is the Usage and Cost Analytics API, called with an Admin API credential. Linked billing belongs to Claude Platform OAuth, currently a Beta Service.